"Couldn't reach the MCP server," Claude reports when Nikhil tests the connector for his gym-booking app. The message puzzles him, because his remote MCP server logged the request. His login service, on the other hand, logged nothing at all.

That pattern is a common symptom of an OAuth discovery failure. Claude learns where the authorization server is by reading protected resource metadata, and it has two ways to find that document: a `WWW-Authenticate: Bearer resource_metadata=…` header on the `401` response, or the well-known paths on the MCP server's origin. When the header is missing and those paths return `404`, Claude has no metadata to read and never contacts the authorization server. Nikhil fixes it by adding the pointer:

```http
HTTP/1.1 401 Unauthorized
WWW-Authenticate: Bearer resource_metadata="https://mcp.example.com/.well-known/oauth-protected-resource"
```

The URL can be any HTTPS location that serves the JSON document.